"Understand industry structure" closes Step 5 (Industry Analysis) of Task 1, Company Research, in the initiating-coverage skill that Anthropic includes in the equity-research plugin of its financial-services repository. Under this heading Claude assesses five points: whether the industry is fragmented or consolidated, the barriers to entry, supplier and buyer power, the threat of substitutes, and the regulatory environment.